A community outreach lead must find volunteers for a long study, keep them coming back, and tell them what daily habits may have to change.

Two subsections that Claude drafts under the clinical-trial-protocol skill, from Anthropic's GitHub repository anthropics/healthcare, apply. Section 5.5, Strategies for Recruitment and Retention, describes how participants will be identified, such as through clinic populations, registries, advertisements and referrals, and states that recruitment materials are subject to IRB (institutional review board) approval. It lists retention strategies such as regular communication, flexible scheduling, minimizing participant burden and reimbursement for time or travel. It also gives the target enrollment rate and enrollment period. Section 5.3, Lifestyle Considerations, covers dietary and activity restrictions, if any, and refers back to the inclusion criteria for contraception requirements.